**Q: Three rounds, three new paragraphs of guidance for our Claude app's citation feature, zero movement on the eval. Write a fourth?**

Not yet. Three flat rounds of hill-climbing on one feature is the signal to stop adding content and ask where the failure really comes from. There are three candidates besides the prompt: the grader that scores the output, the harness that runs the cases, and something structural. If any of those is the cause, more guidance just grinds against a wall. Rule them out first, and go back to adding content for the citation feature only if none of them explains the failures.